How much has to be redone to keep forward proxy images up to date? For an MCP tunnel stack in Claude Enterprise, the answer is five steps and no more, with digest pinning counted among them. An administrator preparing for an upgrade, or handling a change of the forward proxy's certificate authority (CA), goes back through that short sequence on each occasion. The sequence is the procedure named "Add the forward proxy's CA to the images", and it applies only if you built images for a forward proxy.